`model_changed`, `system_changed`, `tools_changed` and `messages_changed` are the four `*_changed` types that cache diagnostics can return in `cache_miss_reason` on the Claude Messages API. Seen with a low or zero `usage.cache_read_input_tokens`, any of them means the request changed since the one named in `previous_message_id`. The `type` indicates the cause to fix. These excerpted response fields point to the system prompt:

```json
"usage": {"cache_read_input_tokens": 0},
"diagnostics": {
  "cache_miss_reason": {
    "type": "system_changed",
    "cache_missed_input_tokens": 41850
  }
}
```